**The `name` parameter of Update Federation Issuer**

`name` is an optional body parameter of the Claude API's beta Update Federation Issuer endpoint. It replaces the slug identifier of a federation issuer, a registered external OIDC identity provider. The slug uses lowercase letters, digits and hyphens and is 1 to 255 characters long. It must be unique within the organization, and a duplicate name returns HTTP 409.

```json
{"name": "github-actions"}
```